Between signing in to the cloud provider and running Claude Code Action, the OIDC (OpenID Connect) example workflows generate a GitHub App token. All three examples, for AWS Bedrock, GCP Vertex AI and Microsoft Foundry, share this middle step. It reads an app ID and a private key from secrets, carries the id `app-token`, and calls `actions/create-github-app-token@v2`.

```yaml
- name: Generate GitHub App token
  id: app-token
  uses: actions/create-github-app-token@v2
  with:
    app-id: ${{ secrets.APP_ID }}
    private-key: ${{ secrets.APP_PRIVATE_KEY }}
```